**What the `tunnel-client` log reports**

`tunnel-client` is the container in each gateway pod of a Claude Enterprise MCP tunnel whose log you search to check the connection. When it writes `relay authenticated`, Anthropic has accepted the connect token. On a healthy Helm deployment those lines also list your route names, and the log holds no `at capacity` line. Pod status completes the picture: `kubectl get pods` should show `2/2` in the `READY` column for every gateway pod. Output that differs from this calls for troubleshooting.